**My understanding is that the testing skill in Claude's Vaadin Skills plugin writes UI tests that need neither a browser nor a running server. Is that correct?**

That's correct. The skill is named vaadin-browserless-testing, and it writes browserless tests for Vaadin Flow (Java) applications. "Browserless" here means that the tests verify use cases end to end inside the JVM, the Java Virtual Machine, without a browser or a server. The tests are still end-to-end checks of a use case, even though both of those pieces are absent. The skill is listed as part of the Vaadin Skills plugin in the Claude marketplace.